**We run some workloads through Amazon Bedrock and Microsoft Foundry as well as Anthropic's own API. My understanding is that the 128 MB request limit is only for the native Claude API. Is that correct?**

Yes. The 128 MB request limit for the Messages API and the Token Counting API applies to the native Claude API, where it replaced a 32 MB limit. According to Anthropic, the other platforms keep the limits they already had, which range from 20 MB on Amazon Bedrock to 32 MB on Microsoft Foundry. A 50 MB request, for example, fits on the native Claude API but is over the limit on both Bedrock and Foundry.